The ownership sentence, "You are the owner and long-term maintainer of this codebase, and its design is up to you," carries costs on Claude Fable 5.2. In Anthropic's testing on small coding tasks, output tokens rose by about 70 to 80 percent with it in the prompt. The model also made changes nobody had asked for, many of them new tests and documentation. Some runs went further and changed how an existing feature behaves.